A model served by your organization's LLM gateway proxy can be missing from Claude Code's `/model` picker even though the gateway's list was fetched at startup. If its ID includes neither `claude` nor `anthropic`, it was filtered out, and the way to offer it is a custom model option. Matching IDs also stay out when a `modelPicker` lineup has replaced the built-in choices. The startup query and this name filter belong to gateway model discovery, the feature that `CLAUDE_CODE_ENABLE_GATEWAY_MODEL_DISCOVERY=1` turns on.